The stop reason `max_tokens` marks a Claude API response that was cut off at the output cap set by the request's `max_tokens` parameter:

```json
"stop_reason": "max_tokens"
```

Calling code should count such a response as a failed attempt. It should not retry the request at the same cap. For agentic work the usual setting is 64,000, unless the Effort parameter documentation recommends another value for the target model.